**Q: I keep seeing "register the runner directly" for Claude Code self-hosted runners. Does that take the Agent Proxy out of the picture completely?**

Only partly. Registering a self-hosted runner directly with Anthropic changes the path for two kinds of traffic: the runner's registration and the runner's own calls to Anthropic. Both skip the self-hosted Agent Proxy. The sessions on that runner continue to send their traffic through the proxy. What changes for them is their tokens, which now also work without the proxy, unlike the proxy-bound tokens that sessions get under the default of registering through it. A directly registered runner also needs direct access to the Anthropic API, and sessions can use that access to reach the API without the proxy while it is open.